**Anthropic SDK OpenTelemetry support and nested spans**

The OpenTelemetry support built into the Anthropic SDK places the SDK's work inside traces that an application already records. A span is the OpenTelemetry record of one operation, and a trace groups related spans. With this stable feature, the SDK emits spans for its requests and for the tool uses that the tool runner runs. In the observability platform, those spans appear nested in the application's own traces, so a call to Claude is shown within the application work that surrounds it.